**List Message Batches (Claude API)**

List Message Batches is an endpoint of the Claude API's Message Batches API. It is called with the HTTP method `GET` on the path `/v1/messages/batches`. The endpoint lists all Message Batches within a Workspace, so the Workspace sets the scope of what comes back. Results are ordered by creation time, and the most recently created batches are returned first.

```
GET /v1/messages/batches
```